**Q: Getting "server overloaded" errors at peak hours on the Messages API. An older blog post says to pass `service_tier="auto"` and they go away. True?**

Only for organizations that already hold a Priority Tier commitment. The Claude Messages API does support service tiers, and Priority Tier, which is prioritized over all other requests, helps minimize overloaded errors. But `"auto"` just means "use Priority Tier capacity if available, otherwise fall back to other capacity," and it's already the default. With no commitment, there's no priority capacity to draw on. You also can't buy one now: service tiers are legacy, and Anthropic has stopped selling commitments. Existing holders keep access through their contract end date. For guaranteed capacity today, the route is to contact Anthropic sales.